`rbac_group_deleted` is the `type` returned, together with the group's `id`, when `DELETE /v1/organizations/rbac_groups/{rbac_group_id}` removes a Claude Enterprise group through the Admin API. Former members keep their place in their organizations. They lose the permissions that came from the group's attached roles, and a group spend limit, if there was one, no longer applies to them. The request needs `write:rbac_groups` and returns 400 for `scim` groups, which the identity provider owns.

```json
{
  "id": "rbac_group_01UvWxYzAbCdEfGhIjKlMn",
  "type": "rbac_group_deleted"
}
```